An architect named Ingrid keeps nearly everything on her laptop: project folders, drawings, and the programs she opens every day. She has tried Claude in a browser and wants it to work with what is already on her machine. Her laptop is a Windows model with an Arm processor, and she isn't sure a suitable version exists.

Anthropic's Claude product overview page says the Claude desktop app is available for macOS, Windows and Windows (arm 64), which covers her laptop. The desktop app adds what Claude on the web and on mobile can't reach: the folders and applications on a person's own computer. Anthropic's advice for someone whose work lives there is to start with the desktop app. Ingrid can find it, along with the other app options, on the Download page.